Grading lab write-ups, an eighth-grade teacher finds sentences like "it went up a lot" even though students took measurements all period. The science reference of Anthropic's `k12-lesson-plan-creation` skill lists a non-negotiable for grades 6–8 that covers this case: "Quantitative reasoning is not optional." The condition is the kind of data. If the data is quantitative, students must use numbers, not just qualitative descriptions, in their claims and in their Claim-Evidence-Reasoning (CER) writing. A write-up based on measurements therefore needs the measured values in it. The rule matches the rest of the grades 6–8 structure, where mathematical reasoning is central to the Investigation and students cite specific data points in the Argumentation Discussion.